**`archived_at`, `archivedAt` and `ArchivedAt`**

These three spellings name one field on a Claude Managed Agents (beta) agent. `archived_at` is the base name and the one Python uses, Java and PHP write `archivedAt`, and C# and Go write `ArchivedAt`. The response to an archive request sets the field to the archive timestamp. Archiving permanently makes an agent read-only, so the value marks when that state began. In Python, `isoformat()` formats it for printing:

```python
archived = client.beta.agents.archive(agent.id)

print(f"Archived at: {archived.archived_at.isoformat()}")
```